**Q: My coworker gets a desktop popup from Claude Code on Ghostty. I get nothing. Same version, no config on either side. Why?**

The default behavior of Claude Code differs by terminal. It sends a desktop notification in Ghostty, Kitty, and iTerm2, provided it detects that it is running in one of them. iTerm2 has an extra condition: the notification stays invisible until you turn on iTerm2's alert settings. Apple Terminal has its own silent default based on the bell character. In every other terminal, Claude Code sends nothing by default. So if you use something outside those four, silence is the expected result. To get an alert there, set `preferredNotifChannel` to `"terminal_bell"` in `~/.claude/settings.json`, or configure a Notification hook that runs a command.